**We're splitting our Claude Tag tooling into two jobs: one only reports on Bundle credentials, the other edits them. What key and permissions does each need?**

Both jobs authenticate with an Enterprise Admin API key supplied in the `ANTHROPIC_API_KEY` environment variable. What differs is the scope on the key. The reporting job reads credentials, so it needs `read:claude_tag`. The editing job makes changes to the credentials that a Bundle holds for outside services, so it needs `write:claude_tag`, plus `read:claude_tag` if it also reads them.

Check eligibility before you build either one. The Claude Tag API is in beta under the header `experimental-claude-tag-2026-10-21`, and it's open only to Claude Enterprise organizations.